`insert_line`, the position field of the `insert` command in the Claude API memory tool, must lie within `[0, n_lines]`, where `n_lines` is the number of lines in the file. For a value outside that range, the client-side handler returns this recommended error with the placeholders filled in:

```text
Error: Invalid `insert_line` parameter: {insert_line}. It should be within the range of lines of the file: [0, {n_lines}]
```

The lower bound `0` targets the start of the file, and the upper bound places text after the last line.